**Did every team at Carvana use the in-house Slack bots before Claude Tag came along?**

At least one held out. Carvana's wholesale platform team chose not to adopt the company's two homegrown Slack bots, because it was uncertain how long they would be supported or whether another migration would soon follow. Anthropic's case study reports that the same team came to rely on Claude Tag in production. One of its uses is vehicle lookup. When a vehicle's status needs to be found in an internal system, Claude Tag runs the VIN (vehicle identification number) through Carvana's data warehouse to trace where the vehicle is in the process and what state it is in.